Brinson attribution is available in Claude through the Omega Point connector, which runs the analytics of the Omega Point investment intelligence platform. It measures three effects versus a benchmark: allocation, selection and currency. Omega Point lists it as its own capability, separate from the performance and risk attribution that decomposes results by factor, sector, theme, macro and crowding.